**Q: We haven't set up a design system in Claude and I don't have time this week. I've heard that means Claude Design can't match our product's styling. True?**

That's not true; there is a second route that needs no setup. Open a Claude Code session inside your project's repository and ask for the design there, the same way you would in any conversation: a prototype, a mockup or a set of screens. Claude can read the code and pick up the colors, type and spacing your product already uses.

In a large repository, tell Claude which package or folder holds the components. A design system, which keeps colors, type and components in one place in Claude, remains the recommended option when you have time to set one up.